**I've done plenty of Win32 work but never touched Zoom's SDK. What call actually puts a participant's video into my window?**

With the Canvas API of the Zoom Video SDK for Windows, you ask the user object for its video canvas and subscribe that canvas to a window handle. The Zoom plugin's `video-sdk/windows` skill does it like this:

```cpp
IZoomVideoSDKCanvas* canvas = user->GetVideoCanvas();
if (canvas) {
    ZoomVideoSDKErrors ret = canvas->subscribeWithView(
        videoWindow_,
        ZoomVideoSDKVideoAspect_PanAndScan,
        ZoomVideoSDKResolution_Auto
    );
}
```

Here `videoWindow_` is an `HWND`, the second argument sets the aspect, and the third sets the resolution. The call returns a `ZoomVideoSDKErrors` value, which the skill's pattern compares against `ZoomVideoSDKErrors_Success`.